**Q: I assumed the "client" in MCP is my chat app and that it calls a server. Then I saw the word "host". What's the difference?**

Your chat app is the host. The Model Context Protocol (MCP) distinguishes three roles:

- **Hosts** are LLM applications that initiate connections.
- **Clients** are connectors within the host application.
- **Servers** are services that provide context and capabilities.

So the client is a component living inside your app, and the app as a whole is the host that starts the connection. Whatever supplies the data or capabilities is the server. In the 2026-07-28 specification, communication between these roles is established with JSON-RPC 2.0 messages.